**Following the connect token from prompt to log line in a Docker Compose MCP tunnel**

A Claude Enterprise MCP tunnel stack authenticates to Anthropic with a connect token. Tracing that one secret covers most of a first start.

**Onto disk.** In the deployment directory, this block prompts for the token without echoing it and writes it to `data/connect-token` with mode `0400` and owner `65532:65532`:

```bash
(
  sudo -v && printf 'Connect token: ' && read -rs TOKEN; echo
  [ -n "$TOKEN" ] && printf %s "$TOKEN" |
    sudo install -m 0400 -o 65532 -g 65532 /dev/stdin data/connect-token &&
    sudo ls -l data/connect-token
)
```

A good write shows the current time and a nonzero size in the listing. Then `docker compose up -d` starts the stack.

**At rest.** The token stays in `data/`, next to the TLS key. The CA key is there as well unless you use your own server certificate. Apply your file-permission and encryption-at-rest controls to the directory, and count anyone with Docker access as having root.

**Accepted.** The `tunnel-client` service logs the result:

```bash
docker compose logs tunnel-client | grep -E "relay authenticated|at capacity"
```

Expect `relay authenticated` lines that name your routes and no `at capacity` line. The lines show that Anthropic accepted the connect token. Whether the domain and the certificate are right is proven only by a tool call through the tunnel.

**Not to be confused with the setup token.** The stack keeps its connect token, but the running install and its renewals have no need for the setup token. With the **Setup token** option, have an Owner revoke it as soon as setup passes; until revocation or expiry, its holder can add or revoke a CA on the tunnel.